**Why Claude still waits on a tool function defined as async**

A developer using the beta tool runner in an Anthropic SDK may define a tool function as async and notice that Claude still waits for its result. That is the expected behavior: the runner, which executes the tools Claude calls, has Claude wait on each result. Async syntax in your own code is a separate matter from the Messages API capability that lets Claude keep working during a slow tool call. That capability is called async tools, and the runner doesn't support it.